Learning that two systems' clocks cannot be reconciled, a line lead assumes that the scrap investigation is dead and that she has nothing for tomorrow's meeting. The `root-cause-capa` skill in Claude for Manufacturing, Anthropic's plugin for plant work, treats the situation differently. When misalignment blocks correlation, it tells Claude to report what is known, which is often still a great deal.

Lot clustering, the grouping of failures by lot, is the skill's illustration. After refusing to correlate a spindle-load trace with inspection results, the example answer continues: "the lot clustering holds regardless of timing — all 14 failures trace to LOT-77219 and none to LOT-77188. That analysis does not depend on the clocks." The skill's time-alignment reference calls such an answer more useful than a correlation, because it says which conclusions survive and which do not.